**A button that moved after the screenshot**

A form's submit button slides down the page after a screenshot was taken, and the `x` and `y` read from that image now miss it. Pointing at the element itself avoids this failure, and it also helps with controls that are awkward to hit with a pointer. The Claude API's browser use tool (`browser_toolset_20260801`) provides this through element references, the tags that `read_page` and `find` attach to elements. They survive layout shifts and reflows, so they are the better choice on any page whose accessibility tree is usable.